**I'm new to connectors. I assumed I'd have to learn some query language before I could get anything out of IDC Quanta through Claude. Is that right?**

No. With the IDC Quanta connector, which links Claude to IDC's research library, you ask Claude your question in plain language. What comes back can take one of three forms: a sourced answer, a vendor scorecard or a competitive brief. The connector's listing in the Claude marketplace names four subjects that these can cover, which are market sizing, vendor evaluation, competitive positioning and forecasts. It also says that every figure in the result is linked to the original IDC document.